$0.20 per million tokens (MTok) buys cached input on Claude Opus 5.6 and Opus 5.5, where it equals 0.05× base input, and also on Claude Fable 5.2 and Mythos 5.2, where it equals 0.025×. Claude Sonnet 5.6 and Sonnet 5.5 charge $0.10/MTok (0.05×), while Claude Fable 5.1 and Mythos 5.1 charge $0.25/MTok (0.025×). Most other models sit at about 0.1× base input. These are the cache read prices of Claude prompt caching, and no one rate covers all models.